Procurement at a cement producer asks the developer of an internal kiln-report assistant for a list of cloud resources that must exist before launch. He isn't sure whether storage, an encryption key, or both belong on it.

For Enterprise Frontier Safeguards (EFS), in beta on Claude Platform, only one of them is required. The organization needs its own bucket, on Amazon S3 or Google Cloud Storage. Its own encryption key is optional, and a workspace without one uses an Anthropic-managed key.

Both resources are added in the same place, at the organization level. An Organization Admin opens the Data retention page in the Claude Console (`https://platform.claude.com/data-controls/retention`) and selects **Organization** at the top of the page. Workspaces can use the bucket once **Test setup** passes. If the company does want its own key, it should know that attaching one to a workspace is permanent.